Volunteers at an astronomy club type a topic into a small web form and hope to get slides for that evening's talk. So far the backend asks Claude for bullet points and pastes them into a template with a fragile script.

Anthropic's pre-built `pptx` Agent Skill, a package of instructions and files that Claude loads when relevant, can produce the PowerPoint file itself. With the Python SDK and Claude Opus 5.6 on the Messages API, the pattern is:

```python
response = client.messages.create(
    model="claude-opus-5-6", max_tokens=16000,
    container={"skills": [{"type": "anthropic", "skill_id": "pptx", "version": "latest"}]},
    tools=[{"type": "code_execution_20260521", "name": "code_execution"}],
    messages=[{"role": "user", "content": "Create a 3-slide presentation on X"}],
)
```

Replace X with the volunteer's topic. The `container` list makes the skill available, and the code execution tool runs it. No beta header is involved. The response carries a file ID for the generated deck.